**Q: I stream responses and expected to stitch tool inputs together from fragments. How does that go with Claude's browser use tool, and can I start clicking as soon as a call shows up?**

No stitching is needed for the browser use toolset (`browser_toolset_20260801`). When you stream the response, the `input` for each member tool call, such as `navigate` or `left_click`, comes as one complete `input_json_delta` instead of a series of pieces.

Having a full input early is not a cue to act on it. Wait until the turn has finished streaming, then run the batch, meaning the calls Claude returned in that assistant turn. From there the handling matches a non-streamed response: execute the calls in the order they appear and return one `tool_result` for each in a new `user` message.